### Do I need to build file tools for my agent?

**Asked:** I was about to write custom tools so my Claude Managed Agents agent can open files, change them and hunt for strings in its sandbox. Is any of that already provided?

**Answered:** All of it. The built-in toolset of Claude Managed Agents (beta), `agent_toolset_20260401`, includes five file tools:

| Your need | Tool name |
| --- | --- |
| Read a file from the sandbox filesystem | `read` |
| Write a file to the sandbox filesystem | `write` |
| Replace a string inside a file | `edit` |
| Match files quickly by glob pattern | `glob` |
| Search text with a regex pattern | `grep` |

Note the split between the last two: `glob` matches files by pattern, whereas `grep` searches text. All five are enabled by default once the toolset is in the agent configuration.